Positive momentum, negative momentum and recommended follow-ups are the three buckets of a structured digest that Asana produces daily on renewals in danger. The input is the full set of at-risk renewal tasks across Asana's global portfolio, with the updates, status notes and comments left by each customer success manager. According to Anthropic's article of September 29, 2026, Asana's customer experience organization built the AI agent that does this reading and sorting, and named it At-Risk Renewal.